Update Bundle Credential is a beta endpoint of the Claude API that changes an existing credential of a Claude Tag Bundle. A Bundle credential is a secret that the Bundle holds for an outside service. After the change, the credential keeps the identifier it had before. The route takes two path parameters: `bundle_id`, which starts with `capp_`, and `credential_id`, which starts with `apc_`.

```
POST /v1/organizations/claude_tag/bundles/{bundle_id}/credentials/{credential_id}
```